Haruka, a logistics planner who is more comfortable in Japanese than in English, is writing notes for colleagues on how a Tokyo developer event handled language, and on what a Japanese speaker could have followed there.

At Code w/ Claude 2026 Tokyo, sessions ran primarily in English, and some were given in Japanese. The agenda marked those, for example "The last mile is the spec", which was labeled as presented in Japanese. Live simultaneous interpretation was available in both directions throughout the event, from English to Japanese and from Japanese to English.

Demos and office hours both ran all day, under different rules. Attendees could drop by for a demo between sessions. Office hours required signing up in advance and were held in English, so Haruka notes that a colleague would have needed to book beforehand.